Ingrid, an archivist, has an AI agent cataloguing a large photo collection over many days. Each new session starts without the naming decisions made the day before, and carrying all those notes inside the conversation would crowd out the current work.

Among its context management strategies, Anthropic's guide "Building Effective AI Agents" recommends memory tools. They let agents store and retrieve information outside the context window, the limited span of text an agent holds during a session, using file-based systems that persist across sessions. The guide offers this for hierarchical multi-agent systems, where context that grows too complex can overflow the window and degrade reasoning. With a memory tool, Ingrid's agent could write its naming decisions to files and read them back on a later day, keeping them out of the window until needed.